**Q: I've been working on a RAG pipeline for a while and want to add DeepEval's `@observe` to it. My understanding is that the `deepeval-tracing` skill in the DeepEval plugin for Claude is the one for that. Correct?**

Correct. The Claude marketplace listing for the DeepEval plugin says `deepeval-tracing` is meant to trigger when a user wants to add DeepEval tracing or `@observe` to applications such as an LLM app, an agent, or a RAG pipeline. The skill instruments the AI application with DeepEval's native tracing, and the purpose is to make the application's behavior visible in Confident AI. Sending raw OpenTelemetry traces to Confident AI's Observatory is a different request, which the plugin assigns to its `deepeval-otel` skill.